**Q: I thought every Claude Tag bundle could have its plugins edited through the API. My request works on most of our bundles but one keeps returning 400. Why would that be?**

Not every Bundle accepts API updates. Some Claude Tag Bundles are managed in claude.ai, and trying to update the Plugins of one of them through the Claude API's beta Update Bundle Plugins endpoint (`POST /v1/organizations/claude_tag/bundles/{bundle_id}/plugins`) returns HTTP 400.

That is one possible cause, and the endpoint has several others that share the 400 status. For example, `plugin_not_available` means that the update adds a Plugin not available to the organization, and `plugin_limit_exceeded` means that the update adds an entry and the list would hold more than 200 distinct entries. Read `error.details.error_code` in the response body to see which code you received.